A developer at a bookbinding studio wonders whether her Windows laptop needs different container settings from the ones in a Linux colleague's folder, or just a different way of saving them.

Only the saving differs. The MCP tunnels quickstart for Claude Platform (research preview), which connects Claude to a private MCP server, writes the same proxy config and Compose file on both systems. PowerShell pipes a here-string, a multi-line block of text, into `Set-Content`. The proxy config uses the `@"..."@` form and contains `$env:TUNNEL_DOMAIN`:

```powershell
@"
listen_addr: ":8080"
tunnel_domain: $env:TUNNEL_DOMAIN
tls:
  cert_file: /data/tls.crt
  key_file: /data/tls.key
routes:
  echo: http://hello-mcp:9000
"@ | Set-Content -NoNewline -Encoding ascii -Path config/mcp-proxy.yaml
```

The Compose content goes in an `@'...'@` here-string instead, piped to `Set-Content -NoNewline -Encoding ascii -Path docker-compose.yaml`.